**When does deleting External Storage in the Claude API happen immediately, and when is it refused?**

External Storage is a bucket in the organization's own cloud account, registered with the Claude API. The beta endpoint that deletes it is Delete External Storage:

```
DELETE /v1/organizations/external_storage/{external_storage_id}
```

Deletion happens at once for storage that is pending configuration, for storage that is available, and for storage that is active but was never attached. One exception applies to all three cases: the storage is not deleted at once if an Enterprise Frontier Safeguards workspace policy lists it. Any other storage gets a 400 response, and that response says what to do next. On `draining` storage, the 400 can mean that the delete started a removal that can't be undone.